**How long can channel instructions be in the Claude Tag API, and does padding count? Also, how do I wipe them?**

The limit is 8,192 characters, measured after leading and trailing white space is trimmed, so padding at either end doesn't count. The `instructions` setting holds standing guidance that Claude reads in every session. To remove the text, send blank instructions, which the API clears:

```json
{"settings": {"instructions": ""}}
```

Don't confuse this field with a Bundle's instructions, shown as **Instructions** in claude.ai. Those are separate from the six Claude Tag settings, and this field is labeled **Channel instructions** on a channel's page. The Claude Tag API is in beta and open to Claude Enterprise organizations only.